**Questions about custom headers in the `anthropic` Python SDK 1.x**

*Does `X-Team` count as the same header as `x-team`?*

Yes. Version 1.x ignores casing when it merges the four places that can supply custom headers: `default_headers`, `extra_headers`, `with_options(default_headers=...)` and `ANTHROPIC_CUSTOM_HEADERS`. When two entries share a name, the later one replaces the earlier one.

*Can my entry override a header that the SDK adds on its own?*

It can. Headers set by the SDK take part in the same matching, so a later entry with that name replaces them in any casing.

*Must I match the original spelling to drop a header?*

No. `omit`, which removes a header from the request, compares names case-insensitively too.

*How much header code has to change when moving from 0.x?*

Usually none. Two patterns need a fix, and the rest can stay as it is. The first is one header name written in two casings by code that counted on both lines being sent. The second is a header value of type `bytes`.

*How do I keep sending two values under one name?*

Join them with a comma in one entry. On 1.x the first dictionary below sends only `search`, and the second sends both values:

```python
client.with_options(default_headers={"X-Team": "billing", "x-team": "search"})

client.with_options(default_headers={"X-Team": "billing,search"})
```

This edit is needed only where the code relied on both lines going out.

*What happens to a `bytes` value?*

It raises an error on 1.x, which is a breaking change from 0.x. Call `.decode()` on the value before passing it as a header.